**Why bother with the Claude desktop app? Is the chat any different?**

The chat is the same; the Claude desktop app brings it onto your computer. What it adds is quick entry, which lets you reach Claude from anywhere. On Mac, quick entry does two more things: you can send screenshots and you can dictate. A few other features are tied to the desktop app as well. Add folder, available on paid plans, gives Claude a whole folder to read from and save into, and on most paid plans you can record yourself doing a task once and keep it as a skill (saved instructions for repeated work).